**Cloudglue in the Claude marketplace**

Cloudglue is a plugin listed in the Claude marketplace and made by Aviary Inc. Its listing gives the plugin three purposes, all applied to video collections: analyzing them, searching them, and extracting structured data from them. The work relies on Cloudglue's video understanding platform, so the name Cloudglue refers both to that platform and to the plugin listed for Claude.

The listing shows a developer tier, and the tier for Cloudglue is "Verified." Verified plugins come from developers whose identity Anthropic has verified. For this plugin, the developer behind the label is Aviary Inc.

The plugin provides ten tools, which appear on the listing in this order:

1. `list_collections`
2. `list_videos`
3. `describe_video`
4. `extract_video_entities`
5. `get_video_metadata`
6. `retrieve_summaries`
7. `search_video_moments`
8. `search_video_summaries`
9. `segment_video_camera_shots`
10. `segment_video_chapters`

Each tool name opens with a verb and continues with the thing it refers to, such as collections, videos, entities, metadata, summaries, moments, camera shots or chapters. Several of those verbs echo the plugin's stated purposes: "search" opens two of the names, and "extract" opens `extract_video_entities`. The listing offers the plugin through an "Add to Claude" link.